**Q: My preflight check reads `capabilities.code_execution` from the Models API to decide whether to attach the sandbox tool. A reviewer flagged it. What's wrong?**

It reads the wrong field. Anthropic's Models API has two values with similar names, and they answer different questions:

- `capabilities.server_tools.code_execution.supported` tells you whether the Claude model accepts the code execution tool.
- The top-level `capabilities.code_execution` tells you whether code running inside that tool can call the other tools in your request, as happens in programmatic tool calling.

Your check is about attaching the tool before sending a request, so switch it to `capabilities.server_tools.code_execution.supported`. The top-level value should not be used as a test of tool support.